A Java tool class named `S3Upload` reaches Claude as `s3upload`, with no underscore, because its `U` comes after a digit. Only two positions earn an underscore before an uppercase letter. The `J` in `ParseJSON` follows a lowercase letter, producing `parse_json`. The `P` in `MyJSONParser` sits between an uppercase and a lowercase letter, producing `my_json_parser`. Anywhere else, nothing is inserted. These are the rules of the Anthropic Java SDK's tool name conversion from camel case to snake case.